**Claude Code turned my `:heart:` into an actual emoji while I was typing a prompt. How do I stop that?**

Add `emojiCompletionEnabled` with the value `false` to a Claude Code settings file:

```json
{
  "emojiCompletionEnabled": false
}
```

This Boolean defaults to `true`, and it controls two behaviors together. One is the list of emoji suggestions that appears when you type `:` plus a shortcode in the prompt input. The other is the swap you ran into, where a completed shortcode such as `:heart:` becomes its emoji. With `false`, Claude Code neither suggests emoji nor replaces shortcodes. Any settings file accepts the key, whether user, project, local, or managed.